**I'm terrible at remembering commands. With the Notion plugin for Claude Code, do I have to use slash commands like /notion-search every time?**

No, slash commands are not the only way in. With the Notion plugin for Claude Code, you can ask Claude directly for what you need. The plugin's listing in the Claude marketplace names four kinds of request that work this way: searching your Notion, creating documentation, setting up task tracking, and documenting code changes in your team's knowledge base. Commands such as `/notion-search`, `/notion-create-page` and `/notion-query-database` remain available after installation whenever you prefer them.